**I assumed the build errors guide in Zoom's Windows SDK skill was only about Visual Studio project settings. Does it help with header problems too?**

Header problems are its main subject. In the `zoom-meeting-sdk-windows` skill of the partner-built Zoom plugin (anthropics/knowledge-work-plugins), `troubleshooting/build-errors.md` deals with dependency issues among the Zoom Windows Meeting SDK's header files and with the order in which those headers must be included. The skill names `uint32_t` and `AudioType` as examples of identifiers involved in such errors. The same guide also covers MSBuild, including a command pattern for running MSBuild from git bash. Fixing build errors is step two of the skill's quick start path, right after reading the architecture pattern.